A support team lead is tired of being the go-between. Marketing asks her what customers are saying, engineering asks what they are complaining about, and each time she digs through Intercom and forwards what she finds. She would like those colleagues to work with the information themselves.

The Intercom MCP Server, offered as the Intercom connector in the Claude marketplace, is presented with this aim. Its listing says that it lets "teams across your business, not just support" use customer data in their workflows. The stated result is that "Every team can act with clearer visibility into what customers need."

According to the listing, this works because the server gives AI tools access to Intercom conversations, tickets and user data. The listing on claude.com has an "Add to Claude" option, so she can point the other teams there.